**Ad hoc versus Optimized: the two ends of a modernization maturity model**

Anthropic's code modernization playbook includes an example model of how mature an organization's handling of legacy code is. Its lowest level is called Ad hoc and its highest is called Optimized. The table sets the playbook's descriptions of the two side by side.

| Question | Ad hoc | Optimized |
|---|---|---|
| When does work happen? | Legacy systems are addressed only when failures, retiring programmers or regulatory deadlines force it. | Modernization runs continuously in the background. |
| How is old code understood? | Teams scramble to decode undocumented code, and knowledge lives solely in retiring experts' heads. | Claude reads the legacy code and understands its intent. |
| What is produced? | Teams patch 30-year-old systems. | Claude automatically creates cloud-native microservices. |
| What testing exists? | No test suites exist. | Those microservices come with full test coverage. |
| What planning exists? | No transition plans exist, and there is no documentation. | AI agents proactively scan systems and generate modernization proposals with ROI (return on investment) analysis. |

The playbook refers to Claude here without specifying a model version.

Upkeep of the code also differs. Ad hoc teams add workarounds so that they can avoid touching core legacy code, and technical debt compounds as a result. An Optimized organization has ongoing background work such as removing dead code, optimizing queries and refactoring to modern frameworks.

Regulation appears at both ends. A regulatory deadline is one of the events that force an Ad hoc team to act, whereas at the Optimized level AI automatically generates compliance updates when regulations change. Humans at that level focus on strategy while AI handles routine transformations.